**Listing batches in the Claude API: which endpoint, and what order?**

The endpoint is List Message Batches, reached with a GET request:

```
GET /v1/messages/batches
```

It lists all Message Batches within a Workspace, where a Message Batch is a group of Message creation requests sent together. The ordering is newest first: the most recently created batches appear ahead of older ones. If you created one batch on Monday and another on Wednesday in the same Workspace, the Wednesday batch is returned before the Monday batch.